# Replying to three mid-loop requests

An engineer is running an eval hill-climb for a product owner whose Claude-powered app drafts release notes. The loop repeats four steps: analyze, apply, run, record. Two rules hold throughout. Only transcripts from the *train* split are ever read, and neither the eval set nor the budget changes without going back to the user. Here is how three requests were handled.

**A colleague: "Give the analyzer the whole `traces/` folder so it has more to learn from."**

> We can't. The runner writes a trace for every case, so that folder includes held-out transcripts. The analyzer subagent, which proposes changes, gets train traces only.

**The same colleague: "Two eval cases look redundant. Drop them and use the savings for an extra round."**

> That changes the eval set and reallocates spend, and neither the set nor the budget moves without the product owner. I'll put the question to her before doing anything.

**The product owner: "Next round, add a rule that breaking changes are listed first."**

> Will do. You've named a specific fix, so I'm skipping the analyzer and writing `v4/change.md` directly.

The last reply reflects how `vN/change.md` is produced. An analyzer is unnecessary when the next change is already clear, either because the user named it or because the previous round's result points straight at it. In every other round, the file holds the analyzer's short rationale, which cites the specific traces behind its proposal.